**Network access an SSH host still needs with the offline installer**

The offline installer for Claude Desktop on third-party (3P) removes the need to reach `downloads.claude.ai` when a Linux host is set up for an SSH remote session. It doesn't remove every network requirement from the host. The host must still reach the organization's inference endpoint. If the deployment has an OTLP collector configured, the host has to be able to reach that collector as well.